**Two shortcuts, one safe and one destructive**

A developer building a glossary checker for translators wants two shell shortcuts for her local agent setup: one to switch everything off at lunch, and one to start over. She runs self-hosted Claude Managed Agents through its Docker Compose stack, a development-only setup of server, PostgreSQL database and workers.

The two shortcuts need different commands. The lunch shortcut deletes the containers and leaves the database and the volumes holding session files in place:

```bash
docker compose down --remove-orphans
```

The start-over shortcut adds `-v`, which deletes the database as well:

```bash
docker compose down --remove-orphans -v
```

That erasure is permanent, and the session volumes are removed afterward with a separate `docker volume rm` command. If she chose her own Compose project name, she exports it as `COMPOSE_PROJECT_NAME` before running the `-v` form. Otherwise the command can delete another stack's data.